A game developer counts the words in a character's dialogue by adding one each time a piece of Claude's reply arrives, and his totals keep coming out too low. His game calls Claude on Vertex AI with response streaming, which delivers generated text in chunks as Claude produces it. The count is off because a chunk is not the same as a word. Each text chunk can contain multiple words or even complete sentences, and an application is not guaranteed exactly one word per event. The chunk size depends on how quickly Claude generates each portion of text. His code should treat each chunk as text of variable length. In the Python SDK, he can append whatever `stream.text_stream` yields inside a `client.messages.stream` block, then count words on the accumulated text instead of counting events.